**Stitching a game script together from pieces**

A localization studio translates role-playing game scripts with Claude. Its longest script needs about 220k tokens of output, so a home-made routine cuts the job in two and glues the halves together.

The 128K maximum output on models such as Claude Sonnet 5.6 is the synchronous Messages API limit. On the Message Batches API, the beta header `output-300k-2026-03-24` raises the ceiling to 300k output tokens for these models: Claude Opus 5.5, Opus 5, Sonnet 5.5, Sonnet 5, Haiku 5.5, Opus 4.8, Opus 4.7, Opus 4.6 and Sonnet 4.6. With one of them, a batch request and the header, 220k tokens fits within the limit. The feature is in beta and applies to batches. Claude Mythos 5 isn't among the supported models, and neither is Claude Sonnet 5.6.